A Model Context Protocol (MCP) tool may produce any valid JSON, so the schema for its result need not describe an object: it can validate an array, a primitive or a complex composition. Under SEP-2106 (created 2026-01-06, Final), that result schema is `outputSchema`, and any valid JSON Schema 2020-12 object is accepted there. Only the argument schema, `inputSchema`, still has to declare `type: "object"`. For protocol changes after the proposal was finalized, consult the current MCP specification and its changelog.